If all you need is for a refused Claude request to be retried on another model, with nothing custom in the retry, there is no reason to read the refusal's token and pass it along yourself. The fallback credit, a Messages API beta that lowers the cost of such a retry, can be applied for you automatically. Two features do that: server-side fallback and client-side fallback. Manual redemption of the token is meant for developers writing their own retry logic.